Model aliases in the Claude API never upgrade a structured outputs request from an earlier model to a later one. Earlier here means Claude Mythos Preview and every model with a version number of 5.5 or lower. When a request carries a JSON schema, it stays on those models unless the developer names a later model directly. That name can go in one of two places: the `model` parameter, or an entry in `fallbacks`, the server-side fallback setting.